A freelance marketer named Devon has a new client, a garden supply shop, that wants pop-up offers, a form on its product pages and a free planting guide. Devon would rather not piece together a separate aid for each job and wants to know how much one add-on covers.

The Claude marketplace listing for the Email List Growth - Automations.app plugin names its scope. According to that listing, the plugin's 16 skills cover email list building, lead generation, signup popups, triggers, audience targeting, content gates, embedded signup forms, lead magnets, ebooks and landing pages.

Devon's three requests match items on that list: signup popups for the offers, embedded signup forms for the product pages, and lead magnets or ebooks for the guide. A lead magnet is a resource offered in return for a signup. The plugin is installed with the listing's "Add to Claude" button.